**Guard rules for an async tool client**

These rules suit a validation layer that sits between an application and the Claude Messages API when async tools are in use. An async call can remain running after Claude's turn ends and accept results later.

**Rule A: a JSON reply is provisional.** With structured outputs, Claude may finish a turn while a call is in progress. Accept the response as final only if a completion field in your schema says the work is done or your own records show no running call.

**Rule B: forced choices may select the wait tool.** The handler for a forced turn must cope with a call to the wait tool, which Claude uses to wait on running work. Force tool use only where the model and thinking setting allow it.

**Rule C: block deletions that would strand a call.** Under the `compact_20260112` edit (threshold compaction, not the `compaction` parameter), messages before a `compaction` block are normally disposable. Refuse the deletion if an async call was running at the block, because it needs those messages to accept results. The call ending does not lift this rule.

**Rule D: flag edits to history.** Preserved thinking runs a prefix check on earlier content. Warn on any change to a result that comes before a response with a thinking block. After a compaction summary, warn on dropping or editing a call that was running then, or its latest earlier result. These edits can fail the check, with an outcome that depends on the model.

**Rule E: allow or gate the rest.** Let mid-conversation tool changes through, since adding or withdrawing a tool is supported. Enable inference hooks only for Claude Enterprise organizations.